To cancel a Zoom transcription job that is queued or processing, send `DELETE /aiservices/scribe/jobs/{jobId}`. A `GET` on that same path returns the job's summary or state, and `GET /aiservices/scribe/jobs/{jobId}/files` shows the results for each file. New asynchronous jobs are submitted with `POST /aiservices/scribe/jobs`, while `GET /aiservices/scribe/jobs` lists jobs. Together these five calls make up the batch mode of Zoom AI Services Scribe, as documented in the Zoom plugin's `scribe` skill for Claude.